Patch generation, as described in Anthropic's article "Preparing your security program for AI-accelerated offense," means having a frontier model propose a fix when static application security testing (SAST) or a scanner produces a finding, which Anthropic says it can usually do. Review is still needed. What changes is the developer's job, from "understand the bug and write a fix" to "verify a proposed fix is correct," and the latter is faster. Anthropic applies the same approach to memory-safe migration: LLMs can port a self-contained C module to Rust with tests, and a reviewer can validate the equivalence instead of writing it all from scratch.